**`ZoomEventHandler.on()` and `destroy()` (Zoom Video SDK for Web example)**

`ZoomEventHandler`, an example class in the Zoom plugin's guide to the Zoom Video SDK for Web, tracks its listeners so they can be cleaned up. Its `on(event, handler)` helper calls `client.on` and stores the handler in `this.handlers`, a `Map` keyed by event name. Its `destroy()` method calls `client.off(event, handler)` for every stored handler and then clears the map.

```javascript
// Helper to track handlers for cleanup
on(event, handler) {
  this.client.on(event, handler);
  this.handlers.set(event, handler);
}

// Clean up all handlers
destroy() {
  this.handlers.forEach((handler, event) => {
    this.client.off(event, handler);
  });
  this.handlers.clear();
}
```